**Filling a dropdown with the organization's roles**

An internal tools engineer named Wen is building a help-desk form where staff pick the access role they need. She typed the role names into a constant months ago, and the list has drifted from what the organization really has.

She can read the roles live with the Anthropic TypeScript SDK. Its beta namespace `client.beta.organization.rbacRoles` offers two methods for reading RBAC (role-based access control) roles. `list({ ...params })` calls GET /v1/organizations/rbac_roles and returns a `BetaRBACRolesPageCursor`, which suits the dropdown. `retrieve(rbacRoleID)` calls GET /v1/organizations/rbac_roles/{rbac_role_id} and returns a single `BetaRBACRole`, which suits a detail view. Note that `retrieve` takes only the role ID.

```ts
const roles = await client.beta.organization.rbacRoles.list({ ...params });
const role = await client.beta.organization.rbacRoles.retrieve(rbacRoleID);
```

`client` is the SDK client, and `params` holds the list request's parameters.